Nadia has just joined a museum as its systems administrator and is documenting how its tools behave. A curator mentions that he uses Claude every day through the museum's Enterprise plan and can't remember when he last signed in. Nadia wonders whether something is misconfigured.

He is describing Claude's default. When Shortened session length is not enabled, a session remains active as long as the user stays active, so someone who keeps using Claude stays signed in.

If Nadia wants a fixed limit, Shortened session length supplies it by setting a maximum session length for all users, active or not. On Enterprise plans it is available to Owners, Primary Owners, and members with a custom role that has Identity & Access set to "Can manage," with options of 1, 7, 14, or 28 days. Console Admins have the setting too.